A platform engineer, Nkechi, looks after a fleet of Linux development machines: some Debian, some Fedora and RHEL, and a few Alpine boxes. Her habit is to add software through each system's own package manager rather than piping a downloaded script into a shell, and she wants the team's terminal coding assistant to arrive the same way.

Claude Code supports that route. The terminal CLI can be installed with the apt, dnf, or apk package managers on Debian, Fedora, RHEL, and Alpine, which covers all the distributions in her fleet. These are alternatives to the recommended native install, which on Linux is `curl -fsSL https://claude.ai/install.sh | bash`. Once Claude Code is on a machine, a developer starts it by moving into a project directory and running `claude`, then logging in when prompted on first use.